**When an agent keeps asking for more access**

An engineering manager watching staging costs fears a runaway agent could bury the approval process under hundreds of access requests.

The openshell-policy design in anthropics/claude-quickstarts, for Claude Managed Agents sessions in NVIDIA OpenShell sandboxes, caps this. An agent's requests for network rules are called proposals, and `agentpolicy grow` is the reviewer service that decides them. An agent that floods the reviewer is limited to five proposals per sandbox per pass, with one proof each. A part called the breaker handles what is rejected.

The cap does not remove every cost. In `claude` mode, each proposal that falls inside the ceiling (the signed maximum access for that kind of agent) still costs a reviewer session. The manager should expect a stream of in-ceiling proposals to keep consuming reviewer sessions in that mode.